`./reference.md` and `./forms.md` are relative paths that appear in `pdf/SKILL.md`, the main file of Anthropic's example PDF Agent Skill. They resolve to `pdf/reference.md` and `pdf/forms.md`, bundled files that Claude loads only when needed. Each path is given together with the reason for opening it:

```markdown
For advanced features, JavaScript libraries, and detailed examples, see ./reference.md. If you need to fill out a PDF form, read ./forms.md and follow its instructions.
```

The reference file covers advanced features, detailed examples and additional libraries, and the forms file is read when a PDF form has to be filled out.